A video-streaming company's recommendation team expects next quarter's traffic to outgrow even the Scale tier of the Claude API, and nobody knows whom to ask for more.

The place to start is the Rate limits page in the Claude Console, at `platform.claude.com/spending/rate-limits`. It shows the organization's current limits, and it is where an organization contacts sales when it needs limits higher than Scale, which is the Custom tier.

The route differs on two platforms. On Claude Models on Google Cloud (Anthropic managed) and on Claude Platform on AWS, the team should use **Request higher limits** on that same page, if the option appears. On those two platforms, the page also displays **Custom tier** for every organization, whatever its actual usage tier, so the label alone does not show that higher limits were arranged.